The close-month skill in Anthropic's small-business plugin tells Claude how to handle a missing or doubled ledger. If no ledger is reachable, Claude is to stop, say what is missing by category, and offer the CSV path from the month-end-prep skill rather than produce a partial close packet. The stated reason is that "Reconciliation without a ledger is not a close." If two ledgers are connected, Claude is to ask which one holds the books being closed and name it in the packet.